**Forbidding tool calls while tools are listed in an MCP sampling request**

A request can define a tool `Foo` and still need no tool to be called. SEP-1577, the Model Context Protocol (MCP) proposal for sampling with tools (created 2025-09-30, Final, retained as a historical record), compared how two APIs treated that case. With OpenAI, `tools: [$Foo], tool_choice: "none"` ruled out every tool call. With Anthropic, as the proposal characterised it, `tools: [$Foo], tool_choice: {mode: "none"}` could still lead to `Foo` being called. The stricter OpenAI meaning was the one preferred for MCP, where the setting is the `toolChoice` param of `sampling/createMessage` with `mode` set to `"none"`.